**Why the attach step waits when registering a customer's key**

A platform that registers a key for an Enterprise Frontier Safeguards (EFS) customer through the Claude Platform Admin API ends its work after validation and leaves the external key unattached for now. The key is selected afterward, when the workspace linked to that customer is created. Compared with ordinary external key creation, the request needs one more field to name the customer. A Go or C# developer writes it as `UserProfileID`, a Java developer as `userProfileId` and a PHP developer as `userProfileID`. In the API itself it is `user_profile_id`.